A solo founder asks a beta customer to connect a Zoom account to his scheduling app. The customer starts the authorization, and the installation never completes.

The Rivet SDK runbook in the partner-built Zoom plugin, found in Anthropic's `anthropics/knowledge-work-plugins` repository, covers this in its decision tree for `@zoom/rivet` apps. A failing OAuth install points to a redirect URI or state store mismatch, or to an unsupported receiver mode.

The first two suspects correspond to the options that the runbook requires for User OAuth modules: `redirectUri` and `stateStore`. He should check both for a mismatch. If they are correct, the remaining suspect is the receiver mode that the module client was configured with.

After a fix, the runbook's quick probe is to confirm that the User OAuth install and callback flow works end-to-end.